**I'm moving to Claude Sonnet 5. Thinking is off until I enable it and pick a token budget, right?**

Not on current models. On Claude Opus 5 and Claude Sonnet 5, thinking runs as adaptive thinking and is on by default. Adaptive thinking means Claude decides how much reasoning each request needs, so you have no token budget to manage.

In practice, simple questions often come back quickly, while harder ones get more reasoning time. Two things are worth knowing as you move over: these models omit the reasoning text unless you ask for it, and you still pay for all thinking tokens.